**Losing a geography pin by overriding only effort**

Consider a Claude Managed Agents agent pinned to `"us"`, and a session created with a `model` override meant only to raise effort:

```json
{"id": "claude-opus-5-6", "effort": "high"}
```

That session has no geography pin, because the override stands in for the agent's entire `model` object. The clearing is limited to that one session. To retain the pin or choose another value, write `inference_geo` into the override, where it is honored.